Reviewing his agent's setup, a support team lead spots a clash: the tool connector asks for results in one format, and the task instructions his colleague wrote ask for another.

Anthropic warns about this in "Extending Claude's capabilities with skills and MCP servers" (December 2025). When combining MCP servers, which connect Claude to external tools through the Model Context Protocol, with skills, which teach Claude a workflow, builders should watch for conflicting instructions. Anthropic's example is an MCP server that says to return JSON alongside a skill that says to format as markdown tables. In that case Claude has to guess which one is right.

Anthropic's advice is to divide the responsibilities: "Let MCP handle connectivity, and let skills handle presentation, sequencing, and workflow logic." For the support lead, the choice of how results are presented goes in the skill.